**One big reference file or several small ones in an Agent Skill?**

*I've always merged docs into a single file so nothing gets missed. I assumed the same goes for my skill's `references/` folder. Right?*

For Agent Skills the advice runs the other way: keep each reference file focused. Files in the optional `references/` directory are loaded on demand, when the agent needs them for the task at hand, so a smaller file means less use of the agent's context. If finance rules and legal rules share one large document, a finance task has to load a file that is partly about something else. Split them into `finance.md` and `legal.md`, and the agent can load only the one that applies.